**How to handle PayPal failures in invoice-chase**

The invoice-chase skill in Anthropic's small-business plugin uses PayPal to check whether apparently overdue customers have paid, and to send reminders. These are the steps the skill gives Claude when PayPal causes trouble.

1. **Start with a narrow query.** Use `transaction_status: S` (settled transactions only) and a 7-day window ending today, which is the workflow's default. According to the skill, PayPal's MCP connector rate-limits aggressively when the date window is wide, and the most common cause of a 429 rate limit error is asking for 14–30 days of transactions in a single call.

2. **On a 429, shrink the window.** Retry immediately with a 3-day window. The response payload is smaller and the call usually succeeds.

3. **On a second 429, skip the cross-reference for this run.** Mark every customer in the batch as "PayPal unavailable — verify manually" in the summary table and continue with QuickBooks-only scoring. The caveat must stay in view, because the owner needs to know the check was skipped before approving any sends.

4. **State the limit even when the query works.** The cross-reference catches only PayPal payments, so someone who paid by check or ACH may remain overdue in accounts receivable. Add "PayPal history only — check/ACH payments not verified" to the summary, and let the owner confirm before anything is sent.

5. **Recover from a failed send.** The skill notes that PayPal reminders work only for customers with an active PayPal account. If PayPal returns a send error, queue a mail draft and report it in this form: "PayPal send failed for [customer] — queued as [mail app] draft instead." The reminder is never silently dropped.